**How an MCP client knows how to parse a result**

A Model Context Protocol (MCP) client decides how to parse a result object from a type marker that every server on protocol version 2026-07-28 MUST send. Servers on earlier protocol versions omit the marker, and for backward compatibility the client MUST then proceed as if the value were `"complete"`. The marker is the string field `resultType`, which `CompleteResult` (the result for `completion/complete`) inherits from `Result`:

```ts
resultType: string;
```